Copying the approval payload seemed like a quick way to build the result payload for a chess club's tournament-pairing agent. The developer changed the event type, added the output, and left the ID field as it was. A teammate flagged that line in review.

The teammate is right: the two tool-reply events in Claude Managed Agents (beta header `managed-agents-2026-04-01`) name the field differently. `user.tool_confirmation`, which answers a paused tool call with `allow` or `deny`, uses `tool_use_id`. `user.custom_tool_result`, which returns the output of a tool that the client ran, uses `custom_tool_use_id`. The value in both is an event ID beginning with `sevt_`.

```json
{"type": "user.tool_confirmation", "tool_use_id": "sevt_abc123", "result": "deny"}
```

```json
{"type": "user.custom_tool_result", "custom_tool_use_id": "sevt_abc123", "content": [{"type": "text", "text": "Round 3 pairings saved."}]}
```

Either object goes in the `events` array of `POST /v1/sessions/$SESSION_ID/events`.